**The `session_store` / `sessionStore` adapter**

The `session_store` / `sessionStore` adapter lets the Claude Agent SDK mirror session transcripts to a backend that you run. With transcripts stored there, another host can resume a session, which is what stateless containers and serverless hosts need. The adapter adds a copy and does not replace local writes: the Claude Code subprocess still writes to local disk first.